Before Python code uses the validated JSON from a Claude Agent SDK run that was given a schema, it should rule out three cases: the current message isn't the result, the result is an error, or no structured data came with it. One expression covers all three as the program iterates over the messages from `query()`:

```python
isinstance(message, ResultMessage) and not message.is_error and message.structured_output
```

Only when that expression is truthy does the code go on to read `message.structured_output`.